**New to prospecting here. In Enrichley, shouldn't I start by pulling as many contacts as I can and filter them afterward?**

Enrichley recommends the opposite order. Its advice for the Claude plugin is to build a precise company list first, so that your enrichment spend and your outreach go toward prospects that fit. The features line up with that sequence. Company Lookalike starts from one customer website and finds and scores similar companies. People Search then finds decision-makers at those companies, and Email Finder finds and verifies their work emails. The people and email steps therefore operate on companies that you have already narrowed down.